**Why is my quick file read stuck behind a five-minute build?**
*Claude asked for both at the same time. The read finished almost instantly on my side, so I expected Claude to carry on with it.*

Ordinary tool calls on the Claude Messages API don't work that way. Claude receives no tool results until the slow tool returns, and that includes results from quicker tools it called at the same time. The file read is done, but Claude can't see it until the build ends.

Async tools address this on supported models such as Claude Opus 5.5. Your application answers the build call right away with a `tool_result` block whose `status` is `"running"`, Claude keeps working, and you send the build's outcome when it's ready.